"Hunt the variants" is the exercise in Anthropic's "Claude for Security Leaders, Level 2" workshop that deals with other occurrences of a flaw already found. Attendees turn a finding into a Semgrep rule. They then see Claude search the whole practice app for every other place the same flaw lives and rank what it finds.